Batch sheets at a craft brewery are drafted by an agent, and the developer's shell script treats every quiet moment as a finished job. Half-written sheets keep reaching the brewers.

The script talks to Claude Managed Agents over raw HTTP with the beta header `anthropic-beta: managed-agents-2026-04-01`, and it is missing one case. When a session reports `requires_action`, the agent has not finished: the session is waiting on the client. There are two kinds of answer, both posted to `/v1/sessions/$SESSION_ID/events`.

A tool call paused for approval needs a `user.tool_confirmation` event:

```json
{"type": "user.tool_confirmation", "tool_use_id": "sevt_abc123", "result": "deny"}
```

An allowed call to a custom tool, which is a tool that the client runs itself, needs its output sent as a `user.custom_tool_result` event:

```json
{"type": "user.custom_tool_result", "custom_tool_use_id": "sevt_abc123",
 "content": [{"type": "text", "text": "Tank 4 is empty."}]}
```

The script should hold the sheet back and send whichever answer the session is waiting for.